**Test users and apps that aren't live**

The **Test users** list of a Claude Platform OAuth app determines who can get through linking before the app is live. In linked billing (beta), a person who isn't on that list and clicks the button that returns to the app causes a redirect carrying `error=access_denied` and the app's `state` value. The developer has two remedies: add the person as a test user, or publish the app.